# Worked Example: Reading One Model's Limits with the Anthropic Terraform Provider

Suppose a team wants to see the rate limits that apply to one model in its organization and then prepare to override them for a workspace. The `anthropic_rate_limits` data source of the Anthropic Terraform provider, which is in public beta, supplies both pieces.

```hcl
variable "model" {
  type = string
}

data "anthropic_rate_limits" "target" {
  model = var.model
}

output "covered_models" {
  value = data.anthropic_rate_limits.target.items[0].models
}

output "limits" {
  value = data.anthropic_rate_limits.target.items[0].limits
}

output "entry_id" {
  value = data.anthropic_rate_limits.target.items[0].id
}
```

The optional `model` argument narrows the result to the single entry containing that model. The team can supply a full model name or an alias. If the model is not found, or has no rate limits for the organization, a 404 comes back.

The first output lists the model names, aliases included, that share the entry's limits. It covers the models that the organization has access to, so another organization may see a different list. For entries whose `group.type` is not `"model_group"`, the attribute is `null`.

In the second output, each element has a `type` string for the limiter type, such as `requests_per_minute` or `input_tokens_per_minute_cache_aware`, and a `value` number for the configured limit.

The third output is the entry's own identifier, not the group's, which is `group.id`. It stays stable within the organization and differs between organizations. The team passes it as `rate_limit_id` to set the workspace's overrides for this rate-limit group.